**Decision guide: how much access and autonomy for Claude Tag in each channel**

Claude Tag (beta) is Claude working as a teammate in Slack. Admins choose where it works and what it can reach, which lets healthcare teams keep it out of channels and systems holding protected health information (PHI). These questions draw on Anthropic's September 14, 2026 account of healthcare customers.

**Does the channel hold PHI?** Leave Claude Tag out. It can be off by default, enabled only in approved channels, with DMs disabled. It sees only what a workspace member sees: public channels are readable and keyword-searchable, while private channels are closed unless it is invited. Tennr already confined PHI to a limited set of private channels, which made its rollout quick.

**Which systems does the work need?** Connectors can be scoped per channel. An access bundle can connect the codebase and issue tracker in one channel and leave the EHR, clinical systems, and patient communications inaccessible.

**Does the task require production data?** Insight Health split the access between two agents in its production alerts channel. Claude Tag saw the codebase and Linear. Zeus, built in-house on the Claude Agent SDK, ran on the company's Claude API organization covered by a Business Associate Agreement, queried production data, and masked PHI before the data reached Slack.

**How risky is independent action?** Abe Griffiths of Tennr described the intent for its offer tool channel: "fix problems, modify code, skip PR reviews, and ship." He said that posture would be wrong for a Product or Eng channel, where Claude's role was closer to gathering information or keeping people organized. Drawing lines channel by channel, he said, gave Claude real autonomy where risk was low without granting it everywhere.